Benchling's Claude-powered assistants automatically organize research data in standardized formats. According to Anthropic's case study on the biotech R&D platform, this lets researchers investigate relationships that were previously hidden in disconnected documents. The example it gives is the correlation between drug formulation and effectiveness across multiple studies.